**`stat -c %Y` and `stat -f %m` in a Bash Claude Code status line script**

`stat -c %Y` (Linux) and `stat -f %m` (macOS) each print a file's last-modified time. A Bash script for Claude Code's status line chains them to read its cache file's timestamp on either platform, with `echo 0` as the final fallback:

```bash
stat -c %Y "$CACHE_FILE" 2>/dev/null || stat -f %m "$CACHE_FILE" 2>/dev/null || echo 0
```

The Linux form has to come first. On Linux, the macOS form prints a filesystem report to stdout before it fails, and the surrounding command substitution would capture that text and break the age arithmetic.